Adaptive thinking is a Claude API request setting that hands Claude the decision about when to think and how much. It is turned on through the `thinking` parameter:

```
thinking: {type: "adaptive"}
```

Once it is set, Claude chooses a thinking depth separately for each request. The developer has no token budget to tune, because the amount of reasoning is Claude's call. Pick this setting when you want Claude itself to control its thinking.